No setup is required to get thinking from Claude Opus 5.5, Claude Opus 5.6 or Claude Sonnet 5.6, since it is permanently on for all three. A reviewer who finds a C# request to one of them with only `Model`, `MaxTokens` and `Messages` has not found a missing setting. With the Anthropic C# SDK, a developer may skip the `Thinking` property altogether or assign it `ThinkingConfigAdaptive`, the class for adaptive thinking, and the two forms are equivalent.